# Telling the code grader which validator to run

An evaluation of code generated through the Claude API can mix Python, JSON and regex tasks, and each type has its own syntax validator. The code grader cannot choose among them unless each test case declares the expected output type. That declaration can be produced automatically by updating the example output structure in the dataset generation prompt. It sits next to `task`, in a field named `format`:

```json
{
    "task": "Create a Python function to validate an AWS IAM username",
    "format": "python"
}
```